An operations engineer for a fleet-maintenance agent has been writing a script that compares the YAML configuration, the environment and a list of defaults, all to work out which values the server actually ended up with.

A self-hosted Claude Managed Agents server reports this itself. At startup it logs the settings that you set and most defaults, and each entry says where its value came from. For example:

```text
server.addr=0.0.0.0:8400 (file)
```

This line shows that the listening address, `server.addr`, is `0.0.0.0:8400` and that the value came from the settings file. The origin is useful because a variable overrides the file, and the file overrides the default. For a secret, the server logs `***` in place of the value. She can read the startup log instead, keeping in mind that it covers most defaults, not all of them.